The deploy job of a subtitle-editing tool holds a service account key that covers the whole Claude organization. Its maintainer wants Terraform to work inside the "editor" workspace and is about to request a second, narrower key.

One line may be enough. Some personal keys and service account keys are scoped to the organization, not to one workspace. The Anthropic Terraform provider treats such a key as an organization-level credential unless the provider block sets `workspace_id`:

```hcl
provider "anthropic" {
  organization_id = "00000000-0000-0000-0000-000000000000"
  workspace_id    = "wrkspc_00000000000000000000000"
}
```

With the argument set, the key acts in the workspace that it names and can also manage the organization resources that accept this kind of key. If the key can't use that workspace, the provider stops with an error. This is the exception on the Claude API: for other credentials, `workspace_id` only checks the workspace.